**Can code inside my Managed Agents sandbox call the Claude API?**

*My agent writes scripts that talk to Claude. The cloud environment has its network locked down to a host list. Will those calls go through?*

Some will, provided the host is reachable. In Claude Managed Agents (beta), a cloud environment with `limited` networking lets sandbox code call the Claude API when `allowed_hosts`, the list of hosts the sandbox may contact, covers `api.anthropic.com`:

```json
{
  "type": "limited",
  "allowed_hosts": ["api.anthropic.com"]
}
```

Reaching the host does not guarantee acceptance. The Claude API turns away some calls from `limited` sandboxes, and the outcome depends on two things: what the call does, and which organization owns the key it uses. Fewer calls are rejected before December 14, 2026, so a call that works before that date may be refused afterward.